Mei maintains build tooling for a team that writes Rust and Ruby. She wonders whether an agent's sandbox can install dependencies for both languages, and she also wants to clear out old test setups that are cluttering the account.

Claude Managed Agents environments, the reusable configurations that sessions run in, support six package managers: apt, cargo, gem, go, npm and pip. Both cargo and gem are on that list, and packages are cached across sessions.

Two rules from the launch-your-agent skill's API reference affect her cleanup. Environment names are unique per workspace, so two environments in the same workspace cannot share a name. An environment can also be deleted only if no sessions reference it. Listing, retrieving, archiving and deleting use the standard verbs on `/v1/environments[/:id][/archive]`, so Mei can list what exists and delete only the environments that no session points to.